A technical architect evaluating Anthropic's commerce agents for a telecom client gets three questions in one meeting. Security wants to know which rules are enforced. The integration team asks how their existing systems would connect. Infrastructure asks about running on a different platform.

The `docs/` directory of the `anthropics/commerce-agents` repository has one file per question. `safety.md` covers the enforced rules, listing each with its module and paths and what a deployment adds first. `backends.md` covers mapping a deployment's own systems onto the agents. `deployment.md` covers other platforms. She sends `docs/safety.md` to security, `docs/backends.md` to the integration team and `docs/deployment.md` to infrastructure.